A cinema chain's headquarters combines the activity exports of its three child organizations into a single file, checks it, and watches two thirds of the access records fail. `axt-verify events FILE`, which proves that events you hold are still committed in the Access Transparency transparency log (beta), works against a single organization. Any event whose `organization_uuid` differs from the `--org` value fails with exit status `1`. Divide the export by organization and verify each piece with its own UUID, taken from the Claude Console:

```bash
axt-verify --org "$NORTH_ORG_UUID" events north.export
axt-verify --org "$SOUTH_ORG_UUID" events south.export
axt-verify --org "$WEST_ORG_UUID" events west.export
```

Filtering by activity type is not required, since rows that are not Access Transparency events get skipped without failing.